**Do I need error handling around a retry that passes the credit token as a string?**

*Copied the basic pattern, `fallback_credit_token=token`, and moved on.*

Yes, add some. A plain string gets the default behavior of the fallback credit beta (`fallback-credit-2026-07-01`) on the Claude Messages API: if the token fails, the retry returns a 400 error and you get no answer from the second model. Your own code can handle that error, for example by stepping down through simpler retries. Take care while doing so, since a retry that doesn't continue the partial response can run and bill server tools again.

If you'd sooner not handle the failure, swap the string for `{"token": token, "mode": "best_effort"}`. The answer is then served at the normal price when the token fails.